Not every failed OAuth refresh calls for the same fix: some failures pass on their own, while others mean the user's grant no longer exists. Before deciding, a developer using vaults (per-user credential collections) in Claude Managed Agents, which is in beta, can ask the platform why an `mcp_oauth` credential could not be refreshed. The request is a POST to the credential's own path with a validation suffix, sent with the `managed-agents-2026-04-01` beta header. That operation is named `mcp_oauth_validate`.

```
POST /v1/vaults/{vault_id}/credentials/{credential_id}/mcp_oauth_validate
```